Who on a team can get an organization into the Enterprise Frontier Safeguards beta on Claude Platform? First check whether your Anthropic account team has granted access already, because then nobody has to accept anything. Otherwise, access comes from accepting the terms, a step that also unlocks the ability to switch off Anthropic Human Review. Accepting the terms, using that switch and doing the setup in the Claude Console all belong to someone who holds the Organization Admin role.